Every reply in some workflows arrives late, more than 5 minutes after the previous request. On Claude Opus 5.5 and Claude Sonnet 5.5, bridging all those waits with keep-alive requests (calls that refresh the 5-minute prompt cache) grew costlier at longer waits: slightly more expensive, by a few percent, at 6 minutes, and over 50% more expensive at 45 minutes. Provided few of the pauses run beyond an hour, the setting to buy for this pattern is the 1-hour prompt cache duration.